Prefix-check enforcement on Claude Fable 5.2 and Claude Mythos 5.2 reaches every account. The check verifies that the conversation ahead of a replayed `thinking` block hasn't changed. A harness that edits earlier content and calls either model through the Claude API receives a 400 unless the request sets `prefix_mismatch_behavior` to `"drop_block"`. Record-only mode, where an unset field yields `thinking_mismatch_allowed` entries, is not available on these two models. Claude Fable 5.1 is looser: there, a 400 is possible but not certain.